**Default model setting for a Claude for Teachers organization**

The default model is something admins can set for a Claude for Teachers organization run by a US K-12 school or district. The control is in Organization settings, among the standard Claude Enterprise admin controls that come with the free organization. It sits alongside a related control in the same area: roles, which admins assign to decide which models, features, and connectors each teacher is allowed to use.